**Refusing to pay the normal price on a retry**

A cost-sensitive pipeline may prefer an error to an uncredited retry after Claude refuses a long cached conversation. Fallback credit (beta) has a mode for that preference. In it, a token that doesn't pass its checks produces a 400 and no charge, while an outage of redemption produces a 529. Two further cases also return 400: skipping a continuation that the token requires, and continuing a response with a token that fails. The pipeline therefore has to handle both status codes. The mode with this behavior is `strict`.